**How do I tell whether my prompts are any good? Any Anthropic course on that?**

Anthropic covers this in "Prompt evaluations," the fourth course in its anthropics/courses GitHub repository. A prompt evaluation is a way to measure the quality of a prompt, and the course teaches how to write such evaluations for production. The README's own summary reads: "learn how to write production prompt evaluations to measure the quality of your prompts." Of the repository's five courses, this one is suggested after Real world prompting, which deals with building complex prompts, and before the final course, Tool use.